**What Anthropic's contact for authorities and regulators is reserved for**

Anthropic's Designated Point of Contact for Authorities and Regulators is an email address reserved for three purposes:

1. It serves government authorities and regulators who are seeking a point of contact.
2. It receives official requests for information or documentation.
3. It accepts governmental submissions to remove content.

Inquiries of any other type belong with different mechanisms that Anthropic provides.